**Is `guest_policy` a plain string?**

*Q: I was about to write `settings={"guest_policy": "restrict"}` for our Slack workspace. A colleague says the shape is wrong. What should it be?*

Your colleague is right: the guest policy is an object with a `type`. This Python request to the Claude Tag API (beta, Claude Enterprise organizations only) sets it on a workspace and prints the result:

```python
client = anthropic.Anthropic()

workspace = client.beta.organization.claude_tag.slack_workspaces.update(
    "slws_011CZkZnWa7xPc3uJfZe5LgT",
    settings={"guest_policy": {"type": "restrict"}},
)

print(workspace.settings.guest_policy)
```

The guest policy governs Claude's behavior while a Slack guest is present. Under `restrict`, Claude doesn't answer while a guest is in a channel. Pick your timing with care, because changing a workspace's policy can end Claude's running sessions in every channel that inherits it.